Behind on his Contracts reading, a 1L opens a study assistant expecting finished notes on the next case. He wants to understand why he will get headings and questions to answer.

The case-brief skill in the claude-for-legal law-student plugin from Anthropic has a hard rule called "don't brief it for me." The reason it gives is short: "A brief you didn't write is a brief you won't remember." Every mode of the skill therefore defaults to scaffolding, which means supporting the student's own writing. It produces a template with questions, not a filled-in brief. The student writes each section himself, and the skill then reviews the work, pushes back and suggests what is missing. Choosing the gentler explain-to-me mode over drill-me mode does not change this default.